A subagent in Claude Managed Agents (beta) is an agent that receives a task delegated by the agent the session runs. Each subagent works in its own session thread, and you can list and stream these threads. The delegating agent itself determines what happens next. A subagent's thread stays available until you archive it, which lets the delegating agent send follow-up messages to that subagent after it has reported.